**Q: How do I actually get one of the Claude Agent SDK demos running? Is there one command that launches them all from the top folder?**

Setup is per demo: each has its own directory with dedicated instructions. First clone Anthropic's repository and enter it:

```bash
git clone https://github.com/anthropics/claude-agent-sdk-demos.git
cd claude-agent-sdk-demos
```

Next, pick a demo and change into its directory:

```bash
cd email-agent  # or excel-demo, or hello-world
```

From there, follow that demo's README for setup and usage. Have Bun (or Node.js 18+) and an Anthropic API key ready before you start. Run the demos locally only, because they are not meant for production deployment or use at scale.